During `/claude-api build-eval`, the `claude-api` skill's workflow for building an eval of a Claude app, several decisions go to the user. They include the grader type (how outputs get scored), where the inputs come from, what "good" means for the app, and which guardrails matter. The workflow presents such decisions through the `AskUserQuestion` tool, with its own pick listed first and labelled "(Recommended)". A user can accept the defaults quickly or override any single one.